**Compare and contrast: noise between reps and noise between builds**

Two different sources of randomness can fake a win when you hill-climb a Claude-powered app (iterating edits against a fixed eval). They call for different remedies, and the fix for one does nothing for the other.

| | Per-rep noise | Build variance |
|---|---|---|
| Where it arises | Repeated runs (reps) of the eval score differently | A tuned prompt generates an artifact, such as a retrieval index, that differs on every build |
| How it shows | The baseline's per-rep scores swing widely | It stays hidden when each variant is built once and all reps read that build |
| Covered by the rep confidence interval? | Yes | No, the interval covers only scoring of a fixed build |
| Remedy | More reps, or a calmer slice of the eval | K builds per variant with build-pooled means, or a lever closer to the score |

With wide per-rep swings, an apparent gain cannot be told from variance, and chasing it wastes rounds. The problem is at least visible in the baseline numbers.

Build variance is harder to notice. Each variant contributes one sample of it, every gate misses it, and it may outweigh the scoring noise. One climb showed how large the gap can be: rescoring moved the train mean by roughly ±1.4, yet three builds from one identical prompt spanned ~7 points. All edits had been measured against a single baseline build, which left the loop unable to distinguish any of them from the default.

The second remedy applies when the spread across builds exceeds a plausible one-edit effect. Extra reps over one build cannot expose that spread at any count.